`sdk.config()` is the Zoom Apps SDK call that initializes a mail plugin in the Zoom Mail reference of the partner-built Zoom plugin for Claude. The example passes `popout: true`, the capability `insertContentToMailActiveEditor` and version `'0.16'`. The response's `runningContext` is "mailTab" when the app runs in Zoom Mail, and the catch block treats an error as a sign that the app is not running inside the Zoom client.

```javascript
let sdk = window.zoomSdk;

async function init() {
  try {
    const configResponse = await sdk.config({
      popout: true,
      capabilities: ['insertContentToMailActiveEditor'],
      version: '0.16'
    });
    
    console.log('Running in context:', configResponse.runningContext);
    // Will be "mailTab" when running in Zoom Mail
  } catch (error) {
    console.error('Not running inside Zoom client:', error);
  }
}
```